**Debugging some surprising routing results. Which Claude API setting exposes how a ticket classification was reached, and can I rely on it for every ticket?**

Turn on adaptive thinking with summarized display by adding this to the request:

```
thinking: {"type": "adaptive", "display": "summarized"}
```

Then look at the `thinking` blocks in the response. They give you a summary of how Claude arrived at the classification.

You can't count on one every time. Claude can skip thinking when a ticket is simple, so some responses have no `thinking` block at all. Write your debugging code to accept an empty result, as in this Python line, where `message` is the API response:

```python
thinking_blocks = [block for block in message.content if block.type == "thinking"]
```

An empty list can simply mean that Claude skipped thinking for that ticket.